**True or false: Claude Tag resources in Terraform**

Test each statement, then read the answer. All of them concern the Claude Tag resources in Anthropic's Terraform provider, which manage Claude's settings in Slack through the Claude Tag API. That API is in beta and open only to Claude Enterprise organizations.

**1. Destroying an `anthropic_beta_claude_tag_slack_workspace` resource wipes the workspace's Claude Tag settings.**
False. Both the workspace and its settings stay in place after the resource is destroyed.

**2. Editing `slack` on a channel resource is a convenient way to move Claude to another channel.**
False. Don't change `slack` on `anthropic_beta_claude_tag_slack_channel` to a different channel. When deletion protection is off, the edit causes a channel replacement that removes the original channel along with its sessions and memory, and nothing brings them back.

**3. Workspaces can be imported, just as channels can.**
True. Importing keeps stored settings when Terraform takes over. The procedure matches the one for channels: add an `import` block, generate a resource block with `terraform plan -generate-config-out`, review it, and apply. The block's `to` is an `anthropic_beta_claude_tag_slack_workspace` address.

**4. A workspace import uses Slack's ID, such as `T01ABCD2EFG`.**
False. It uses the `slws_` ID, which the List Slack Workspaces endpoint returns.

**5. A newly connected workspace is already covered by a monthly Claude Tag limit.**
False, unless someone has saved one in claude.ai. Until then Claude Tag has no monthly limit of its own, so check the Claude Tag spend limit before turning Claude on there.

**6. Every setting left out of a resource gets cleared.**
False, by one exception. Terraform clears omitted settings and an inherited value applies, but a channel's reply mode isn't cleared.